May 2025 and August 2025 both describe how recent Claude Opus 4.6 is, but they mean different things. August 2025 is the model's training data cutoff. May 2025 marks the point through which Claude Opus 4.6 knows the most and is most dependable. Anthropic calls that earlier date the reliable knowledge cutoff.